Render jobs at a small animation studio sometimes stall, and artists keep asking the one technician whether the machine is out of disk, short on memory or stuck on a script. He wants a helper that looks for itself.

These are system tasks, a common use of the Claude API's bash tool. Claude asks for a shell command in a `tool_use` block, and the technician's application executes it and returns the result. The usual patterns are:

```bash
df -h && free -m                              # check resources
ps aux | grep python                          # manage processes
export PATH=$PATH:/new/path && echo $PATH     # set up the environment
```

The `export` carries over to later commands because the application keeps a single bash process alive, which preserves environment variables. The technician should run that shell in isolation as a least-privileged user, set CPU, memory and disk limits (for example with `ulimit`), and log every command.